# MCP Tasks: Returning a Handle Instead of an Answer

Some tool calls in the Model Context Protocol (MCP) cannot return instantly. A CI pipeline, a batch job or a human approval may take seconds, minutes or longer. MCP Tasks is the protocol extension for executing such long-running operations asynchronously. The server does not make the client wait. It returns a durable task handle, and the client uses that handle to poll for progress, to provide input when the work needs it, and to retrieve the final result, even after reconnecting.

The obvious alternative is blocking, which means holding the connection open until the work finishes. Blocking occupies a connection for the entire duration of the operation. Many clients and transport intermediaries also impose timeouts, and those timeouts make blocking impractical beyond a few seconds. A task removes the need for a long-lived connection, because the server answers with the handle and the client checks back with separate requests.

Each task carries status metadata with one of five values:

| Status | Meaning |
| - | - |
| `working` | The operation is in progress. |
| `input_required` | The server needs client input before it continues. |
| `completed` | The operation finished and the result is available. |
| `failed` | A JSON-RPC error occurred during execution. |
| `cancelled` | The operation was cancelled. |

The last three values are terminal, so the task's state does not change once it reaches one of them. A task may also carry status messages, which give the client a view of progress. These messages are optional, so a client should not count on receiving them.

The full specification and documentation for MCP Tasks are on GitHub in the modelcontextprotocol/ext-tasks repository, at https://github.com/modelcontextprotocol/ext-tasks.